A family law professor is about to review her first student memo and wants to know whether the case citations in it will have been checked. That depends on whether a research tool is connected. The cold-start-interview skill in Anthropic's claude-for-legal legal-clinic plugin tells Claude to advise connecting one before the first case review or memo. Claude's message explains the difference: with no research tool, every citation is flagged as unverified, and with one, citations are verified against a current database. The way to connect depends on the product. In Cowork, she goes to Settings → Connectors. In Claude Code, she authorizes the tool when a skill prompts her to.